**`append()` and `load()` in `PostgresSessionStore`**

`append()` in `PostgresSessionStore` stores transcript entries with a single multi-row `INSERT`. The matching `load()` retrieves them with `SELECT entry ... ORDER BY id`, where `entry` is the column holding each transcript entry and `id` is the `BIGSERIAL` column that orders them. `PostgresSessionStore` is the reference Postgres session-store adapter for the Claude Agent SDK for TypeScript, offered as code to copy and not maintained as production code.